An Admin in a Claude Enterprise organization who tries to reach the settings for Claude Meetings (beta) can't open them, because the built-in Admin role has no access to that page. A member whose role is set to "Custom" gets in when one of their custom roles carries Owner access (Manage), which is itself in beta. Opening the Directory page in Organization settings takes a different grant on the custom role: Directory management, set to Manage.